Steps to reproduce the problem, the behavior that was expected, the behavior that actually occurred, details of the environment, and any relevant logs or error messages all belong in a bug report for the Anthropic SDK for Rust. The report is filed by opening an issue on GitHub, which is also where someone with a question should go. Both instructions come from the SDK's contributing guide.